**Q: I believed effort could only live at the top level of a Claude request. Is there really a way to set it inside the conversation?**

Yes. The Claude Messages API has per-message effort: you add a `system` message to the `messages` list, and it sets a new effort level for the later turns. Effort is the control for how many tokens Claude spends responding. Unlike a changed top-level `output_config.effort`, a per-message change keeps the prompt cache.

Your model has to support the feature. Claude Sonnet 5.5 does on supported platforms, using a per-message `output_config`. On that model, use adaptive thinking if you vary effort by turn, because with the `between_tools` thinking type a per-message `output_config.effort` at a different level returns a 400 error.